A single-threaded Managed Agents agent on Amazon Bedrock has no multiagent orchestration configuration, so its `multiagent` attribute reads null. The system prompt (`system`) and the `description` also read null until someone sets them. Tool configurations arrive in `tools` with all defaults already filled in, and available skill folders arrive in `skills`. Each value comes from `anthropic_beta_bedrock_agent`, a data source in the Anthropic Terraform provider.

```hcl
data "anthropic_beta_bedrock_agent" "lookup" {
  agent_id = "<agent ID>"
}

output "single_threaded" {
  value = data.anthropic_beta_bedrock_agent.lookup.multiagent == null
}
```